Before moving a warehouse scheduling assistant to Google Cloud, a platform engineer drafts an internal reference of the audit, encryption and data handling controls that the new setup offers, so teammates stop asking him one by one.

For Claude Models on Google Cloud (Anthropic managed), the Anthropic-run Claude API reached through a Google Cloud project, his list has six entries:

* The Compliance API setting is controlled in the Claude Console.
* The Activity Feed is available through the API.
* The Safety Cases API is available in beta.
* Customer-managed encryption keys (CMEK) work with Google Cloud KMS keys.
* Zero data retention (ZDR) is available on request.
* HIPAA readiness is available.

One interaction belongs in the reference too. Enabling HIPAA readiness in the Claude Console requires an organization without ZDR, so those two entries can't be combined in one organization that way.